# Review notes: a Claude Code settings file for a Vim user with a wide monitor

A developer asked for a review of this `~/.claude/settings.json`. She had four goals: stop display flicker, edit prompts with Vim keys, leave INSERT mode with `jj`, and get shorter lines of prose.

```json
{
  "env": {
    "CLAUDE_CODE_NO_FLICKER": "1"
  },
  "editorMode": "vim"
}
```

**The `env` block is correct.** Setting the `CLAUDE_CODE_NO_FLICKER` environment variable turns on fullscreen rendering, the mode in which scrolling happens inside Claude Code. The variable can also be set in the shell before Claude Code starts: `CLAUDE_CODE_NO_FLICKER=1 claude` in Bash or Zsh, or `$env:CLAUDE_CODE_NO_FLICKER = "1"; claude` in PowerShell. Screen reader mode is the exception, since Claude Code renders plain scrolling text there except in attached background sessions.

**`editorMode` is correct.** The value `"vim"` enables the Vim-style editing mode for the prompt input. The same option is available through `/config` → Editor mode, and setting Editor mode back to `normal` turns it off.

**The `jj` mapping is missing.** She had planned to add it to the keybindings file, but Vim motions aren't remappable there. A two-key INSERT-mode sequence such as `jj` is mapped to Escape with `vimInsertModeRemaps`, which belongs in user settings.

**Line length is unaddressed.** In a wide terminal, every line of prose in Claude's responses stretches across the whole window. Adding `maxProseWidth` to her settings wraps that prose at a set number of columns.